A plugin made with **Create with Claude** in claude.ai or the Claude desktop app is a personal plugin. It is meant for the person who created it, and it lives on that person's account. Saving it does not turn it into a listing in Anthropic's plugin directory. A creator who later wants a directory listing follows a separate submission route. A plugin here means a package of skills, commands, and connectors.